What looks like a short video in Claude can actually be code. When a user on a Team or Enterprise plan describes an animation, Claude writes code that sets text, charts, shapes, and images in motion. The piece of work Claude produces is an artifact, and the template behind it is called Motion. This is how Claude Motion, currently a beta feature, builds every animation.